Pushwoosh ManyMoney, a Claude marketplace plugin for operating a Pushwoosh project from an AI client, comes with two limits stated in its listing. First, each action it takes runs under the Pushwoosh permissions of the user. Second, it does not expose the sending of live messages. The listing calls that omission intentional and gives the reason: preventing accidental broadcasts.